**Troubleshooting: GitHub access that ends early or lingers in Claude Desktop**

These entries cover the local GitHub connector, the built-in github-mcp-server that Claude Desktop on third-party inference runs for a `managedMcpServers` entry with `server` set to `github`.

**Claude still reaches GitHub after `gh auth logout`.** When the connector uses the GitHub CLI sign-in (an entry with no `clientId`, Claude Desktop 20.10192.0 or later), a connector that is already running keeps its access after the logout. Access ends when the user clicks **Disconnect** or quits Claude Desktop.

**The user must connect again after switching accounts in GitHub CLI.** This is expected. Claude Desktop remembers the account name the user agreed to and fetches the token from GitHub CLI at every connector start, so a different signed-in account needs a new connection.

**Users of an entry with a `clientId` have to sign in again.** Check whether the token was revoked, or whether an admin edited the entry's `name`, `host`, `clientId`, or `scope`. The encrypted token on the device is reused only until one of those happens, and **Disconnect** in connector settings deletes it. Expiry alone isn't the cause, because Claude Desktop renews expiring tokens without a new sign-in.

**Repository files remain in a project after access was removed.** In Claude Desktop 20.12914.0 or later, projects can hold copies of repository files. If the account can no longer open the repository, the user disconnects GitHub, or an admin blocks `get_file_contents`, removal waits until the user next opens the project's page or Claude works in the project. Copies that somebody edited stay. Every copy also stays while the user's GitHub sign-in is expired or revoked, while GitHub is unreachable, and while the GitHub IP allow list refuses the device, even if repository access is gone. Deleting the project deletes the copies.